**What happens when messages are too big for one model call**

Dropping images and PDFs comes first, and summarizing comes second, when a self-hosted Claude Managed Agents server has more message data than one model call is allowed to hold. Should neither step bring the size down far enough, the session terminates. The allowance is 64 MiB by default, written as `67108864`, and it should go higher only when your model gateway takes bigger calls. It is controlled by `limits.max_model_request_bytes`, whose environment variable is `CMA_LIMITS__MAX_MODEL_REQUEST_BYTES`.